A home-repair marketplace renames a plumber's account by fetching the record, changing the name, and posting the entire object back. The Claude API rejects the update with a `400`.

The record is a Claude Platform user profile, and the fetched object includes `enforcement_status` and `enforcement_actions`. Those fields report restrictions and bans, and Anthropic sets them. A create or update request that contains either one returns a `400`. Since `POST /v1/user_profiles/{id}` changes only what is sent, the request should contain just the new `name`.

The marketplace's own verdict on an account has a separate home: `external_user_details.account_status`. If staff later suspend the plumber, the update sends `{"account_status": "suspended"}` inside `external_user_details`. That value expresses the marketplace's decision, while `enforcement_status` reports Anthropic's open actions.